**Choosing the branch or commit of a plugin marketplace to validate**

To validate one exact commit of a GitHub plugin marketplace, send its full 40-character SHA; to validate the tip of a branch, send the branch name, such as `main`. Sending neither checks whichever branch a claude.ai synchronization would read. That is usually the default branch, and when it isn't, the returned report names the branch in its `ref` field. The optional request parameter for this choice is also called `ref`, on the Claude Enterprise Plugins API endpoint Validate Plugin Marketplace Repository.